# Why renaming one model is not enough: advisors and speed

Many migrations to Claude Fable 5.2 begin by changing a single model name. Two settings stored near that name need attention in the same edit.

## The second model name

The advisor tool, which is in beta, involves two models: the executor, which runs the request, and the advisor, which gives it advice. Each has its own `model` value. Claude Opus 5 as executor works with several advisors, including Claude Opus 5 itself and Claude Fable 5.1. Claude Fable 5.2 as executor accepts just two.

| Advisor | Claude Opus 5 executor | Claude Fable 5.2 executor |
|---|---|---|
| Claude Opus 5 | Accepted | 400 error |
| Claude Fable 5.1 | Accepted | 400 error |

The advisor's `model` therefore has to become `claude-fable-5-2` or `claude-mythos-5-2` when the executor changes. The same update applies to a Claude Managed Agents agent that has an advisor. Claude Mythos 5.2 is available only to organizations verified through Anthropic's verification programs.

## The speed setting

Fast mode is requested with `speed: "fast"`, and its treatment depends on the product.

- **Claude Managed Agents:** if the agent's `model` object sets `speed: "fast"`, delete it when the agent moves to Claude Fable 5.2.
- **Messages API requests on the Claude API:** the setting may stay, provided fast mode is available for the destination model, as it is for Claude Fable 5.2. Claude Opus 5 needed the `fast-mode-2026-02-01` beta header. Claude Fable 5.2 does not, and leaving the header in place breaks nothing. A team that keeps fast mode should measure cost again at fast mode prices, which for Claude Fable 5.2 are $16 USD per million input tokens and $80 USD per million output tokens.